**Change request: repurposing a reviewer setup for price monitoring**

Our team runs a code reviewer on Claude Managed Agents through the Python SDK and now wants a competitor-pricing report. Copying the setup unchanged will not work. Four changes are requested.

**1. Web tools.** The reviewer's `agent_toolset_20260401` entry lists `{"name": "web_fetch", "enabled": False}` and `{"name": "web_search", "enabled": False}` in `configs`. Current prices have to be read from the web, so the pricing agent needs `enabled` set to true on both.

**2. Network reach.** Product has given us the competitors' sites, so we stay on `limited` networking and put those sites in `allowed_hosts`, accepting that the sandbox can reach them too. Should a later version need sites we cannot enumerate up front, `unrestricted` is the alternative. It grants full egress to the whole sandbox, so we would present it to the job's owner with that warning rather than choose it ourselves, and would keep secrets and sensitive files out.

**3. Kickoff.** The reviewer starts from `user.message`. A report is a single checkable deliverable, like an artifact or a PR, which calls for `user.define_outcome`: the harness scores each iteration against a rubric and the agent keeps revising until it passes. The outcome event replaces the message. Sending both is not an option.

**4. Rubric.** The first draft is a set of concrete criteria that we expect to tune:

- Location: one `report.md` in /mnt/session/outputs/.
- Sourcing: each claim carries a source URL.
- Structure: a summary table with a row for every competitor.
- Freshness: prices current as of the run date, with each row stating where it was read from.
- Completeness: no placeholder text, TODOs or empty sections left behind.